Ethics was among the factors that led micro1, a recruiting company running AI-powered technical interviews, to pick Claude after evaluating multiple models. The company described Anthropic as "a safety-minded research company" and said it really valued "Anthropic's commitment to ethical standards." Those words, quoted in Anthropic's case study, belong to micro1's Head of Partnerships, Sydney Levin.